**`user.custom_tool_result` written by the server**

`user.custom_tool_result` is the result event for a call to one of the agent's custom tools in Claude Managed Agents (beta). In a session with async tools, the server writes this event itself when it closes such a call, with `is_error` (`isError` in Java and PHP, `IsError` in C# and Go) set to `true`. From then on, an answer from your code doesn't affect the call. The thread's status can still react to that late answer by going `running` and then idle again.